The thinking block, the part of a Claude API response that holds the summary of Claude's reasoning, is optional when streaming with adaptive thinking. With `thinking={"type": "adaptive", "display": "summarized"}` in a Python SDK request to Claude Opus 5.6, Claude can skip thinking, and the stream then starts with text. Code that handles the stream must not assume that a thinking block is present.